# How to fetch every RBAC Role with curl

This procedure retrieves all RBAC (role-based access control) Roles of a Claude Enterprise organization from the Claude API's List RBAC Roles endpoint. Only Claude Enterprise organizations can use the RBAC Roles API.

**1. Make the first request.** Send a GET request with your key as a bearer token. The `anthropic-version` header is optional for this endpoint.

```bash
curl https://api.anthropic.com/v1/organizations/rbac_roles \
    -H 'anthropic-version: 2026-10-21' \
    -H "Authorization: Bearer $ANTHROPIC_API_KEY"
```

**2. Choose a page size.** With no `limit` query parameter, a page holds up to 20 roles. Any number from 1 to 1000 is allowed, so `?limit=1000` asks for the largest page available.

**3. Read the three top-level fields.** The roles are in the `data` array. The boolean `has_more` tells you whether results exist past this page. `next_page` is a string or null, and it carries the cursor for the following page.

**4. Request the next page.** When `has_more` is `true`, copy the `next_page` value into the `page` query parameter. If the first response ended with `"next_page": "eyJjdXJzb3IiOiAicmJhY19yb2xlXzAxIn0"`, the second call is:

```bash
curl "https://api.anthropic.com/v1/organizations/rbac_roles?page=eyJjdXJzb3IiOiAicmJhY19yb2xlXzAxIn0" \
    -H 'anthropic-version: 2026-10-21' \
    -H "Authorization: Bearer $ANTHROPIC_API_KEY"
```

The cursor is opaque, so pass it back exactly as you received it. The `page` parameter takes that token and is not a page number.

**5. Repeat until the list ends.** Collect the contents of `data` from each response and continue until one arrives with `has_more` set to `false`.